The names "Developer API key" and "Admin API key" describe what each Claude Platform key is mainly for. The Developer key works with the APIs that call Claude, among them Messages, Files, and Managed Agents. The Admin key works with the APIs that manage an organization and report on it, such as the Admin API and the Compliance API. The Admin key can't call Claude, so it is no substitute when code needs to send a message.